To keep costs down, a developer at a wedding-venue marketplace plans to have older tool output dropped automatically from an inquiry-sorting agent's prompt, assuming fewer tokens means a smaller bill.

On Claude Platform that lever is context editing, and Anthropic's numbers argue for measuring before adopting it as a cost cut. On August 19, 2026, Anthropic ran two triage jobs on Claude Sonnet 5 with prompt caching and input trimming on. On the 20-issue job, context editing cleared at least 2,000 tokens once the prompt passed 20,000, and cost rose 73%. On the long job, it cleared at least 40,000 tokens once the prompt passed 50,000, and cost rose 4%, which the comparison counts as no change. Both settings kept the three most recent tool uses.

Neither job got cheaper, so the developer should price runs with and without context editing before shipping it.